**Two conditions for cache-safe thinking blocks**

Thinking blocks passed back in a Claude API conversation leave the prompt cache intact under two conditions: the receiving model can read them, and they are returned unchanged. Readability is model-dependent. No model released earlier than Claude Fable 5.2 or Claude Mythos 5.2 reads the thinking blocks that those two models produce. A request that replays such blocks to an earlier model is processed with the blocks dropped by the API, and a dropped block changes the messages cache from its position onward.